`StartRawRecording()` should be called before a Zoom Meeting SDK bot subscribes to audio, according to the Zoom plugin's Linux transcription bot guide. The same guide says to use heap memory mode, `ZoomSDKRawDataMemoryModeHeap`, for raw data. Its example sets that mode for audio in the `InitParam` passed to `InitSDK()`:

```cpp
InitParam init_params;
init_params.strWebDomain = "https://zoom.us";
init_params.enableLogByDefault = true;
init_params.rawdataOpts.audioRawDataMemoryMode = ZoomSDKRawDataMemoryModeHeap;

SDKError err = InitSDK(init_params);
```